**Troubleshooting: stray backslashes, dollar signs and asterisks in a command-line tool built on Claude**

**Problem.** A command-line engineering calculator sends questions to one of Claude's latest models through the Claude API and prints the answers in a terminal. Formulas appear as `\frac{a}{b}` between dollar signs, and explanations are scattered with `**` and `#`.

**Cause of the backslashes.** These characters are LaTeX, a markup notation for math. Claude's latest models use it by default for mathematical expressions, equations and technical explanations, and plain text has to be requested.

**Fix.** Add this instruction to the prompt:

```text
Format your response in plain text only. Do not use LaTeX, MathJax, or any markup
notation such as \( \), $, or \frac{}{}. Write all math expressions using standard text
characters (e.g., "/" for division, "*" for multiplication, and "^" for exponents).
```

Under that instruction, a circle's area is written with ordinary characters, as in `pi * r^2`.

**Cause of the asterisks and hashes.** These are Markdown, the markup for bold text, headings and lists. Check two things in the prompt.

First, look at how the rule is phrased. "Do not use markdown in your response" only names what to avoid. Describe the result you want instead: "Your response should be composed of smoothly flowing prose paragraphs." An XML format indicator, a tag whose name describes the format, is another option: "Write the prose sections of your response in `<smoothly_flowing_prose_paragraphs>` tags."

Second, look at how the prompt itself is formatted. A prompt's formatting might influence Claude's, so a system prompt full of headings and bullets can work against the request. Rewriting it without Markdown can reduce the Markdown in the reply.